**The watch-monitors starter for Claude Tag**

The Claude Tag starter prompt for watching monitors asks Claude in Slack for a recurring check:

```text
every morning at 7, check the dashboards and post one line per service
```

It states a schedule (each morning at 7), an action (checking the dashboards), and the shape of the post (a single line for each service). Change the time or the output format to suit your own team.